To alert staff when Anthropic limits a campaign creator, a crowdfunding site watches the last-modified timestamp on each creator's Claude Platform record. One creator was restricted, the timestamp stayed the same, and no alert fired.

The record is a user profile, and its `updated_at` is the wrong signal. Changes to `enforcement_status` (the one-value summary) and `enforcement_actions` (the open restrictions and bans) don't reliably update that timestamp. Anthropic sends no webhook events for these changes either.

The site should poll and compare the fields themselves:

1. At regular intervals, list user profiles with `enforcement_status[]=restricted` and `enforcement_status[]=banned`, requesting pages until `next_page` is `null`.
2. Compare both fields with the values stored last time.
3. Read a profile's disappearance from the list as either no open action or a deleted profile.

On Claude Platform on AWS, these fields don't always report actions.